Field names for Claude Managed Agents (beta) permission settings change with the SDK language. `default_config.permission_policy`, as written in Python, becomes `defaultConfig.permissionPolicy` in Java and PHP and `DefaultConfig.PermissionPolicy` in C# and Go. C# and Go also capitalize `tools` and `name` as `Tools` and `Name`. `mcp_server_name` appears as `mcpServerName` in Java and PHP, `McpServerName` in C#, and `MCPServerName` in Go. `mcp_servers` follows that pattern: `mcpServers` in Java and PHP, `McpServers` in C#, and `MCPServers` in Go.